**Is there a Claude plugin that checks whether my website is accessible?**

Yes. The Claude marketplace lists a plugin called Accessfy Accessibility Checker – WCAG 2.2, whose site is accessfy.ai. It uses Accessfy to check web pages, HTML, and Word or PDF documents for accessibility problems under WCAG 2.2, the Web Content Accessibility Guidelines. Results come with a score broken down by standard and by POUR principle, where POUR stands for WCAG's four principles: perceivable, operable, understandable and robust. Detection is only part of it. According to its listing, the plugin also fixes findings in your code, simulates a screen reader, and produces reports.